`footerLinksRegexes` is a Claude Code setting that renders extra clickable badges in the footer below the input box. A badge appears when one of the configured regexes matches turn output. Turn output means tool results, including file contents and fetched pages, and Claude's own responses. The setting is meant for IDs printed by project CLIs, such as review tools and issue trackers, which it turns into session links.